**`stop_reason` values across one budgeted turn**

`stop_reason` marks the stages of the agentic turn in Anthropic's task budget example, where three Claude API requests share one 100,000-token advisory budget (beta header `task-budgets-2026-03-13`). The first response ends in a `bash` tool call with `stop_reason: "tool_use"`. The client runs the tool and resends the history with a `tool_result` appended, which continues the same turn. The third response delivers the final findings report with `stop_reason: "end_turn"`. An agentic turn is everything Claude does in response to one user message that carries no tool results.